Anthropic's article "Deploying AI from pilot to production" (September 14, 2026) argues that "pilots are designed for success." Their teams are handpicked, often for enthusiasm and capability, and they work on a defined scope with clear timelines. Their budgets are often protected and insulated from normal organizational dynamics. The article concludes that these traits make pilots unrepresentative of the conditions under which AI programs run in production.